A genealogy research helper built on the Claude Messages API keeps returning to the same family tree for weeks, and its developer wants old turns condensed without writing that logic herself. Her first draft reused one string in two places, which is an easy mistake because the feature needs two similar identifiers.

The feature is threshold compaction, a beta capability that summarizes older context automatically once the conversation reaches a token threshold. Turning it on takes both of these:

- The edit `{"type": "compact_20260112"}` in the `context_management.edits` list. It uses an underscore and an unbroken date.
- The beta header `compact-2026-01-12`, which uses hyphens throughout.

In the Python SDK:

```python
response = client.beta.messages.create(
    betas=["compact-2026-01-12"],
    model="claude-opus-5-6",
    max_tokens=16000,
    messages=messages,
    context_management={"edits": [{"type": "compact_20260112"}]},
)
```